As generative AI models improve, their boundaries move, which raises the question of whether lessons about them go out of date. The four underlying properties do not change with those improvements: steerability, working memory, knowledge, and Next Token Prediction persist. That stability is the basis on which Claude Academy's AI Capabilities and Limitations course calls its material durable.